**Finding out which tools a Claude Code session has**

Provider, platform, and settings together determine which tools Claude Code loads, so the set can differ between setups. In a running session, type the question "What tools do you have access to?" and Claude replies with a conversational summary. When you need the precise names of tools supplied by MCP servers, use the `/mcp` command.